SEP-2640, the Model Context Protocol (MCP) Skills Extension proposal created on 2026-04-23 and now Final, defines only the transport binding for skills. The skill format is delegated entirely to the Agent Skills specification. That covers directory structure, YAML frontmatter, naming rules, and progressive disclosure, the model that governs how hosts stage content into context. The extension does not redefine, constrain, or extend the format, and future revisions of the Agent Skills specification apply automatically.